Obscure wording can make an eval case look hard, but the score then reflects how well the model deciphers the prompt. A better case describes its problem in plain terms and relies on that problem for the challenge. When auditing cases, look for ones where phrasing is the real obstacle and suggest plainer wording. The principle behind this check is that difficulty comes from the problem, not the prompt.